**OAuth-protected MCP server, Claude Managed Agents. Token goes in the `mcp_servers` entry and I cron the refresh, right?**

Neither part is right. The agent's `mcp_servers` array declares only `{type, name, url}` for each server and carries no auth. In Claude Managed Agents, MCP authentication goes through vaults, the resources that hold credentials.

Create the credential with `client.beta.vaults.credentials.create`, then attach the vault to the session through `vault_ids`. The agent says which server to use, and the session supplies the credential for it. You can skip the cron job as well, because Anthropic auto-refreshes OAuth tokens using the stored refresh token. Before creating a session, check that every MCP server on the agent has a vault credential.